`--documents` mode of the `/chronology` skill, in the litigation-legal plugin of Anthropic's claude-for-legal repository, is exempt from the skill's conflicts gate when it runs against an ad-hoc document set that has no matter slug. That gate otherwise has Claude refuse, in `--matter` mode, any matter missing from `_log.yaml`. The exemption carries a limit: the skill says such outputs should be treated as pre-matter research and should not be filed as if they were matter work product.